"Do I send only the token, or everything again?" wonders a developer whose plant-identification service pulls January's Claude usage in small chunks. The first response from the legacy Usage and Cost API arrived with `"has_more": true` and `"next_page": "page_xyz..."`, meaning more results are waiting.

The follow-up request keeps the original `starting_at`, `ending_at` and `limit=7`, and adds the token under the name `page`:

```bash
curl "https://api.anthropic.com/v1/organizations/usage_report/messages?\
starting_at=2025-01-01T00:00:00Z&\
ending_at=2025-01-31T00:00:00Z&\
limit=7&\
page=page_xyz..." \
  -H "anthropic-version: 2026-10-21" \
  -H "x-api-key: $ANTHROPIC_ADMIN_KEY"
```

The response field is called `next_page`, while the request parameter is called `page`. The developer swaps in each newly returned token until `has_more` is `false`. `$ANTHROPIC_ADMIN_KEY` holds an Admin API credential, and this legacy API serves Claude Console organizations. New integrations should use the Usage and Cost Analytics API (beta).